An MCP tunnel install in Claude Enterprise whose release is too old has two possible ways forward. Moving to the latest release is the normal one. The exception is a research preview tunnel running something earlier than 3.0.0, which needs the steps for upgrading from research preview. To tell which kind you have, an Owner opens the tunnel under **Organization settings > Tunnels** and looks for a **Beta** badge, a **Beta token**, or a missing **Connect tokens** section. The tunnel client reports the outdated release with `is below minimum supported version`.